The upgrade ticket for a real-estate appraisal drafting tool says "change model, close ticket." Its effort level, expected response times and long system prompt were all tuned on Claude Fable 5.

Several tasks remain after the switch to Claude Fable 5.2 (`claude-fable-5-2`). Re-run the effort sweep, which means comparing effort levels on your own evals; Claude Fable 5.2 supports all five levels and defaults to `high`. Set a new baseline for cost and latency. Prices alone have changed, to $8 USD input and $40 USD output per million tokens from $10 USD and $50 USD on Claude Fable 5. Then review the system prompts, skills and other instructions being carried over, because they were designed for earlier models.